An organization that wants Claude in Slack to go beyond one-off requests and run work on its own has two related skills to build as well: setting up the places where Claude has context, and writing tasks so that they go well. Together, these three topics make up the practice of working with Claude Tag across an organization. Claude Tag is the Anthropic product that lets team members tag Claude in their Slack workspace.